**Which object in Claude Platform represents our OIDC login system, and what must I supply to make one from code?**

That object is a federation issuer. In Workload Identity Federation (WIF), an issuer registers an OIDC identity provider with your organization and gets an ID that starts with `fdis_`. When you create one through the Admin API, you pass a `name`, the provider's `issuer_url`, and a `jwks` setting that controls how Anthropic fetches the provider's signing keys. The call needs an OAuth token with the `org:admin` scope. In the Python SDK, with GitHub Actions as the provider:

```python
import anthropic

client = anthropic.Anthropic()

issuer = client.organization.federation.issuers.create(
    name="github-actions",
    issuer_url="https://token.actions.githubusercontent.com",
    jwks={"type": "discovery"},
)
print(issuer.id)  # fdis_...
```